Two Secrets deserve a look when a Claude Enterprise MCP tunnel rollout on Helm doesn't finish. The first is the server certificate's Secret. Should it be absent, or lack a key, the fix is rerunning setup or recreating `tunnel-tls`, and the pod status that prompts this check is `Init:0/1`. The second is the Secret that `tunnel.connectTokenSecret` refers to, which must contain a key called `connect-token`. Inspect it when a new pod reports `CreateContainerConfigError`.